Getting prototypes to market fast and scaling AI-powered platforms with agentic coding workflows are the two uses of Claude examined in a founder story that Anthropic cites in its Founder's Playbook. The story, "How three YC startups built their companies with Claude Code," covers three Y Combinator companies: HumanLayer (F24), Ambral (W25) and Vulcan Technologies (S25).